Every sub-feature of Claude Managed Agents, which is in beta, carries the HIPAA status "Not eligible". Cloud sandboxes are among those sub-features: they are the isolated Linux containers that sessions receive from a `type: cloud` environment. Because the status spans all sub-features, using a different part of Managed Agents does not change it, and a project that requires HIPAA eligibility cannot obtain it from this product.